`name` and `description`, the two required frontmatter fields in an Agent Skill's `SKILL.md`, each have a size limit and a content restriction.

| Field | Maximum length | XML tags | Other rule shown here |
|---|---|---|---|
| `name` | 64 characters | Not allowed | |
| `description` | 1,024 characters | Not allowed | Must be non-empty |

An Agent Skill is a package of instructions and optional resources for Claude, and `SKILL.md` is the file each one must include.